A climbing gym's coaching app sends Claude the same long instructions and the same tool definitions with every message, and the bill shows them charged each time. The system prompt also opens with the member's last workout, which differs per call.

When an identical system prompt and tools are re-billed on every Claude API call, prompt caching is the lever, and automatic caching is the form to enable first. It lowers cost without lowering output quality, and it stays on permanently.

The workout line must move. Anything dynamic above the cache breakpoint, the point up to which the prompt is cached, undermines caching, so that content goes into the user turn. To validate the change, run the sample sequentially and measure from the second request on. Otherwise the 1.25x cache writes dominate and the saving looks like a regression.